Cloud sessions are where Claude does agentic work in the unified Claude experience, the merger of Claude chat and Claude Cowork. Each session runs in its own isolated virtual machine. For Claude Enterprise, network egress, meaning outbound network traffic from that machine, is off by default. Credentials for connectors are kept outside the sandbox in which the work runs.